**Q: What does Claude Code do if the Bash sandbox breaks, either at launch or halfway through a session?**

That is governed by `sandbox.failIfUnavailable` in a policy that enables sandboxing. Set to `true`, it behaves like this:

- **At launch:** if sandboxing fails its startup check, for example because a required package is missing, Claude Code exits.
- **Later in the session:** if sandboxing fails after startup, Claude Code refuses sandboxed commands. Two kinds of commands can still run at that point: excluded commands, and commands a developer types after `!`.

Remove the key and the launch behavior changes: Claude Code runs Bash commands unsandboxed when sandboxing fails its startup check.

```json
{
  "sandbox": {
    "enabled": true,
    "failIfUnavailable": true
  }
}
```